An onboarding coordinator at an architecture firm is trimming the first-day checklist. One item asks each new designer to link Claude to the firm's design and task tools by hand, and she would like to delete it.

Claude's enterprise-managed authorization, announced by Anthropic on June 18, 2026, makes that item unnecessary for supported MCP connectors, the Model Context Protocol links that bring context from work tools into Claude. An admin authorizes a connector once. Users then inherit access through the groups and roles they already have in the identity provider (IdP), the system that governs company logins. A designer who belongs to the right IdP group finds the connector there the first time she opens Claude. Anthropic describes the result as "zero-touch connector setup for the end user."